A developer building a TypeScript travel-booking agent runs a slow lookup before each tool call. She needs the details of the call, and she wants the lookup to be cancellable without inventing a shared flag.

Claude Agent SDK hook callbacks, the functions that run on agent events, already receive what she needs. Every callback gets three arguments. The first is the input data, a typed object with event details, such as the tool's name and input for a `PreToolUse` hook. The second is the tool use ID. The third is a context, which in TypeScript holds a `signal` property, an `AbortSignal` for cancellation. She passes it to her own `slowLookup` function:

```typescript
const lookupHook: HookCallback = async (input, toolUseID, { signal }) => {
  await slowLookup(input, signal);
  return {};
};
```

A Python callback takes the same three arguments, `(input_data, tool_use_id, context)`, but in Python the context is reserved for future use.